# Briefing: Meta and Snapchat Advertising in Social Ads by OG

**Subject.** Social Ads by OG is a plugin in the Claude marketplace through which users create, manage and report on ads in Claude, on live accounts. Its platforms are TikTok Ads, LinkedIn Ads, Meta Ads, Snapchat Ads, Pinterest Ads and Reddit Ads. This briefing covers its Meta and Snapchat components.

**General coverage.** According to the listing, the plugin's range takes in campaigns, budgets, rejected ads and pixels, and it produces paid social reports across platforms.

**Meta.** The `meta-ads` component is for Facebook and Instagram. Its listed scope falls into three groups:
- Structure: campaigns, ad sets and ads.
- Formats: Instagram post ads, click-to-WhatsApp, Messenger and Instagram Direct ads, and lead forms.
- Audience and measurement: audiences, pixels and conversions.

**Snapchat.** The `snapchat-ads` component can be grouped in a similar way:
- Structure: ad accounts, campaigns, ad squads and ads, shown with delivery and review status.
- Reporting: performance reports with breakdowns and attribution windows.
- Assets and audience: creatives and media, and audiences.

**Points of contrast.** Audiences appear in both entries. The level named between campaigns and ads is the ad set on Meta and the ad squad on Snapchat. Much of the Meta description is given to ad formats, three of them involving messaging through WhatsApp, Messenger or Instagram Direct. The Snapchat description gives more room to status and to the shape of its performance reports.